Amara is writing the onboarding guide for new hires at a museum and wants to tell them whether they can grade Claude's answers and pass that opinion to Anthropic. Her web developer also asks whether Anthropic's support access is switched on for coding sessions.

Both answers are in the Compliance API's effective organization settings, retrieved with `GET /v1/compliance/organizations/{organization_id}/settings`. The boolean `claude_ai_feedback_collection_enabled` corresponds to the admin setting "Rate chats" and reports whether members can rate Claude's responses and share that feedback with Anthropic. The boolean `claude_ai_ccr_support_sharing_enabled` reports whether the Anthropic support access setting for Claude Code sessions is on. The organization must belong to the API key's organization hierarchy, or the call returns 404. Settings that the organization's administrators cannot change are generally omitted from the list, so Amara's developer should handle a missing name.